**Briefing: n8n and its AI Workflow Builder**

*The company.* n8n is a medium-sized software company in the EMEA region that builds on the Claude Platform. Its product lets technical teams build, orchestrate and deploy reliable AI workflows and agents, and it pairs a visual builder with custom code. According to the Claude customer case study "n8n turns natural language into workflow automations with Claude," n8n had earned more than 170,000 GitHub stars, which put it in the top 50 projects of all time. Its customers ranged from solo founders to Fortune 100 companies.

*The product.* The AI Workflow Builder is a chat-based tool, powered by Claude, for creating and debugging n8n workflows. A user describes what they want to automate, and Claude works out which pieces to assemble and how. Doing that job previously meant understanding node types, connection logic and configuration options.

*The schedule.* n8n had been shipping AI features since 2023. The first iteration of the AI Workflow Builder went from concept to production in roughly two months.

*The reported result.* The case study says the builder delivers roughly 80% of a target workflow with no manual assembly, so experienced engineers handle the final refinements. First-time users gain something different. n8n has thousands of templates, but many people choose the platform for unique use cases that no template covers, and the builder gives them a place to start. Ophir Prusak of n8n's Product Marketing team put it this way: "It helps first-time users get over that initial mental hump of 'I don't know what I don't know.'"